When the `model` value for a memory-rebuilding job should come from the Sonnet or Haiku family, five IDs are valid: `claude-sonnet-5-6`, `claude-sonnet-5-5`, `claude-sonnet-5`, `claude-sonnet-4-6` and `claude-haiku-5-5`. They correspond to Claude Sonnet 5.6, 5.5, 5 and 4.6 and to Claude Haiku 5.5, which stands alone as the supported Haiku option. The job in question is a dream, a research preview feature of Claude Managed Agents on the Claude API that curates an agent's memory store from past sessions.